The `thinking:` argument of `$client->messages->create()` in the Anthropic PHP SDK configures extended thinking. Setting its `type` key to `'adaptive'` selects adaptive thinking, where Claude decides when and how much to think. The call below uses Claude Opus 5.6 and also adds `'display' => 'summarized'` so that thinking text is returned.

```php
$message = $client->messages->create(
    model: 'claude-opus-5-6',
    maxTokens: 16000,
    thinking: ['type' => 'adaptive', 'display' => 'summarized'],
    messages: [
        ['role' => 'user', 'content' => 'Solve: 27 * 453'],
    ],
);
```